Anil Wang had been installing Claude Code plugins on a spare machine just to see what each contained, then uninstalling them. It worked, but installing also enables a plugin by default, so the code could run before he had decided anything.

Claude Code can inspect a plugin without installing it. Anil clones the repository that holds the plugin's directory and runs this in his shell:

```bash
claude --plugin-dir <plugin directory> plugin details <plugin name>
```

The command reads the plugin's files without starting a session. It prints a `Component inventory` covering the plugin's skills and commands, its agents, its hooks along with each hook's event, and its MCP and LSP servers. That shows him what Claude Code finds in the plugin while nothing is installed.